**Fiona Fung at Code w/ Claude SF 2026**

Fiona Fung, Director of Engineering for Claude Code and Claude Cowork, spoke at Code w/ Claude SF 2026. Fung walked through how the team's processes and structure changed once agentic coding, meaning coding done with AI agents, became the default way of working. Anthropic covered the talk in the article "Running an AI-native engineering org", dated June 3, 2026.